`rbac_group_grants_owner_access` and `rbac_group_owner_access_unconfirmed` are two error codes that the Claude API's Add RBAC Group Member endpoint can return. Both come with HTTP status 400, and both appear as the value of `error.details.error_code` in the response body. The endpoint is in beta, adds a User to an RBAC Group, and is open to Claude Enterprise organizations only. It can return the general HTTP errors too.